**Q: Checklist for what a Claude tool description should say?**

In a Claude Messages API tool definition, the `description` is plain text that you write and Claude reads when deciding whether to call the tool. A good one covers four things:

1. What the tool does.
2. When to use it, and when not to.
3. What each parameter means.
4. What it doesn't return.

A project lookup tool, for example, can state that it returns current facts about a single project, that it is only for questions about a specific project, that its `fields` parameter fetches just the fields a question needs, and that it returns no permit or invoicing information. Plan on at least three to four sentences, more for a complex tool.